Choosing among Anthropic's own Claude API, Claude Platform on AWS and Claude Models on Google Cloud (Anthropic managed) does not change whether Messages API requests can be submitted in bulk and processed asynchronously. The answer is the same on all three: available, with all models. A developer running large-scale evaluations on the AWS platform has the same batching option as a colleague on the Google Cloud one. That shared feature is batch processing, provided by the Message Batches API.